With ten minutes before a meeting, a case reviewer at a commercial health plan wonders whether she can get the clinical evaluation of a request done now and handle the letter afterward.

She can, because the prior-auth-review-skill in Anthropic's anthropics/healthcare repository pauses between its two stages. The first stage, Subskill 1 (Intake & Assessment), takes 3-4 minutes by the skill's own estimate and writes its consolidated output to `waypoints/assessment.json`. When it finishes, Claude asks:

```
Ready to proceed to Subskill 2? (Y/N): ___
```

If she types Y, the review moves on to Subskill 2, Decision & Notification, which produces the final decision and the provider letter. If she types N, the skill saves and exits, and she can leave for her meeting.